**Design note: where knowledge and access stay in Claude Tag**

Claude Tag separates a person's direct message (DM) with Claude from the shared workspace. This note describes that boundary and what it costs.

*Memory.* Claude keeps notes that it shares across the workspace, and nothing learned in a DM is ever added to them. What Claude learns in your DM is kept to that DM, and the memory from it is available only to you.

*Connectors.* A connector links your Claude account to one of your tools, such as email or calendar. In a DM, Claude uses these only for what you ask it to do. You control the list: any connector can be disconnected in your Claude account's connector settings.

*The cost to shared learning.* Suppose you tell Claude that reports should lead with open questions. Saved in a DM, that preference affects your DM and nothing else. Stated in a public channel, it benefits every person in that channel. Corrections follow the same rule.

*The cost to collaboration.* A DM keeps the work with one person. A colleague has no way to contribute knowledge, fix an answer from Claude, or continue the task during your absence. Copying the output into a channel later leaves a gap as well, because a correction made to the pasted result happens where Claude does not learn from it.

Questions, tasks, and responsibilities that belong only to you fit a DM. When colleagues need to see or continue the work, or when a correction should help the people in a channel, ask in the channel from the start.